Before adding a plugin to Claude Code, an IT administrator at a design agency likes to know which of its parts run on the staff laptops and which run elsewhere. He is looking at the Ory Agent Plugin, Ory's plugin for Claude Code that offers scaffolding skills, a local Ory instance, and authentication, authorization and audit for every tool call. Its marketplace listing names one MCP server among the included components, called Ory Claude MCP, and labels it "Runs on your computer." That answers his question for this component: the Ory Claude MCP server runs locally, on the machine of the person who has the plugin installed. The plugin also bundles skills, slash commands and hooks, which the listing shows separately from the MCP server.